`POST /users` is step 1 of the flow in "User and Meeting Creation Chain", a guide in the Zoom plugin of anthropics/knowledge-work-plugins. The full endpoint is `https://api.zoom.us/v2/users`, and calling it creates a Zoom user. The request carries an `action` value chosen from four options, and the guide lists `user_id` and `status` as what comes back.

```
POST /users
action: "create" | "autoCreate" | "custCreate" | "ssoCreate"
Returns: user_id, status
```